Teleskope and Strac both use the Claude Compliance API, Anthropic's API for monitoring Claude activity from security tools, to deal with sensitive data. Teleskope scans Claude Enterprise conversations and files for sensitive data that is already present, which helps security teams find and investigate exposure and enforce their data security policies. Strac detects sensitive-data exposure, monitors usage, and generates audit-ready security insights. Conversation content comes through the Compliance API for Claude Enterprise only, not for Claude Platform.